`claude-3-5-haiku-20241022` identifies Claude Haiku 3.5, which Anthropic retired on February 19, 2026. The effect depended on the platform. On the Claude API, requests to the model began returning an error. On Amazon Bedrock and Google Cloud, the model remained available at that time. Anthropic recommended upgrading to Claude Haiku 4.5.